An associate's client, a retail chain's general counsel, likes to see proposed edits marked on the page before approving anything. The associate is about to draft a letter to bidders with Claude and wants to know what kind of file she will have at the end and whether it suits that review.

The process-letter skill, in the Investment Banking plugin from Anthropic's anthropics/financial-services repository, specifies its output in step 5 of its workflow. The deliverable is a Word document (.docx) with professional letter formatting. It contains a firm letterhead placeholder, a spot reserved for the firm's letterhead. The step also calls for a track changes version for client review. That version fits another of the skill's notes: the client should review and approve the letter before sending, since the client may want to adjust tone or terms.